Zoom Account Authorization is the use case built on a Server-to-Server app and the grant type `account_credentials`. Its industry names are Client Credentials Grant, M2M (Machine-to-Machine) and two-legged OAuth, meaning that no user is involved. The `zoom-oauth` skill in the Zoom plugin for Claude recommends it for backend automation on your own account. The token request shows the grant type:

```bash
POST https://zoom.us/oauth/token?grant_type=account_credentials&account_id={ACCOUNT_ID}

Headers:
Authorization: Basic {Base64(ClientID:ClientSecret)}
```